In a language tutoring app, a learner asks Claude for a Spanish sentence and then types "Now make it past tense." Claude has no sentence to change, because the app sent only the newest line.

By default the Messages API is stateless, so each request must carry the full conversation history. To continue a conversation, the app adds the response's `content`, unchanged, to `messages` as an `assistant` message, and then adds the next `user` message. In the Anthropic Python SDK:

```python
import anthropic

client = anthropic.Anthropic()
messages = [{"role": "user", "content": "Give me a Spanish sentence."}]
first = client.messages.create(
    model="claude-opus-5-6", max_tokens=1024, messages=messages
)
messages.append({"role": "assistant", "content": first.content})
messages.append({"role": "user", "content": "Now make it past tense."})
second = client.messages.create(
    model="claude-opus-5-6", max_tokens=1024, messages=messages
)
```

The second request to `claude-opus-5-6` contains three messages, including the sentence that the learner wants rewritten.